Nadia is designing a dashboard card that summarizes a company-wide webhook. Before drawing the layout she needs to know what information a lookup gives back.

The Claude API's Get Organization Webhook Endpoint operation, `GET /v1/organizations/webhooks/{webhook_endpoint_id}`, returns a `BetaOrganizationWebhookEndpoint` object, which represents a webhook endpoint belonging to the organization rather than to one of its workspaces. The example 200 response has nine fields: `id`, `created_at`, `description`, `disabled_reason`, `enabled_events`, `name`, `state`, `updated_at` and `url`.

She uses `name` as the card's title, shows `url` and `description` beneath it, places `state` next to `disabled_reason`, lists `enabled_events`, and puts the two timestamps in the footer. The operation is in beta. Requests need `anthropic-beta: webhooks-2026-10-07` and return `404` without it or before Anthropic enables the organization. Organizations with HIPAA readiness enabled do not have access.